**Q: Does Claude Code have any guard against wiping my home directory with `rm`, even if the command is buried in a script?**

On macOS, Linux and WSL, yes. Claude Code 2.1.347 (December 14, 2026) added a check that refuses to `rm` your home folder, the whole disk or a top-level system folder, even inside a script. Two exceptions apply: the check doesn't run on self-hosted runners, and it doesn't run with a temporary config folder.

Windows got a narrower check in 2.1.348 (December 15, 2026). It refuses an `rm` of your home folder typed directly in a Git Bash command, but not one in a script, in `bash -c` or in PowerShell.